**Last-turn prefill and the models that reject it**

Last-turn prefill is a Claude API request pattern in which the final assistant turn holds a partial message for Claude to continue. Claude 4.6 and later models, along with Claude Mythos Preview, do not support this pattern and return a 400 error. The restriction covers only that final turn, so assistant messages placed elsewhere in the conversation behave as they always did. Claude models released before the 4.6 generation still accept prefills.